The environments API of Claude Managed Agents (beta) manages reusable container templates through six operations:

| Operation | Request |
| --- | --- |
| Create | `POST /v1/environments` |
| List | `GET /v1/environments` |
| Get | `GET /v1/environments/{id}` |
| Update | `POST /v1/environments/{id}` |
| Delete | `DELETE /v1/environments/{id}` |
| Archive | `POST /v1/environments/{id}/archive` |

Get, update and delete share one path and differ only by method, with update using `POST`.